A solo developer has just finished one feature and is about to start the next, with a nagging sense that something earlier may be broken. The team behind ARIA, the factory-maintenance project that won the Best Use of Claude Managed Agents prize at Anthropic's Built with Opus 4.7 hackathon, offered advice for that moment: "Let Claude audit."

Co-builder Idriss Benguezzou's recommendation is about order. Before building the next thing, ask Claude to find whether anything is wrong with what has already been built. "That loop is underrated," he said. He and Adam Hnaien estimated that Claude Code wrote ~80% of ARIA's raw lines while they made domain logic and design decisions by hand. For the developer, following the advice means pausing now, asking Claude to check the existing work for problems, and only then moving on.